**Where Claude can set reminders**

Reminders in Claude Desktop on third-party (3P) reach more places in version 20.24353.0 or later: Claude can set them in chats and in a scheduled task's run, in addition to tasks in the Claude tab. A reminder is something that Claude sets for a later time, either because the user asked to be reminded or to have something checked, or for Claude's own follow-up. Reminders in tasks in the Claude tab are available from version 20.12914.0.